Enrollment in Claude centralized management, in beta on Enterprise plans, doesn't merge a company's child organizations (the individual Claude organizations under its parent). Each one remains a separate organization with a hard data boundary and keeps its own users, roles and projects. Child organization admins still control everything inside their own organization: users, roles, organization settings and organization-level security controls such as IP allowlisting and session duration. They can't see or change parent-level settings such as SSO enforcement.